**Q: Someone on my team insists screen control is Opus-only. We'd rather use Sonnet or Haiku. Are we stuck?**

Your teammate is mistaken. Four Sonnet models support the computer use tool: `claude-sonnet-5-6`, `claude-sonnet-5-5`, `claude-sonnet-5` and `claude-sonnet-4-6`. Two Haiku models do too: `claude-haiku-5-5` and `claude-haiku-4-5-20251001`.

Each of these works with some version of the tool, which isn't necessarily the newest one. Claude Sonnet 4.6 shows the difference: it supports computer use only through `computer_20251124`, a version that requires a beta header, and not through the `computer_toolset_20260801` toolset. Confirm the tool version for whichever model you choose before writing the request.